`max_tokens` is one of the limits that can leave a thinking block without a summary on Claude Opus 5.6 and Claude Sonnet 5.6. On these models the Claude API delivers a block's summary after the reasoning in it ends. If the limit interrupts the reasoning, the block comes back with no summary, and a refusal or an error that interrupts the reasoning has the same effect. Whether the request streams makes no difference, since non-streaming requests lose the summary too.